The value `error=server_error` tells Claude that your authorization server couldn't sign the person in during sign-up from your connector, a beta service on Claude Platform. It covers a sign-in request to `auth.claude.com` that fails for any reason other than `access_denied`. Don't send it on the first failure. Keep Claude's saved authorization request, offer to try again, and redirect with `error=server_error` only if that attempt fails too. The redirect uses the `redirect_uri` and `state` from Claude's request.